The list of assistants at a vintage record store reads "grader," "grader-2," "grader-final." Whenever the owner's nephew wants Claude to describe sleeve wear differently, he builds another one and swaps the ID in the shop's listing tool.

Managed Agents, in beta on Claude Platform, has a call for changing an existing agent's behavior, and it is preferred over creating a new agent:

```
POST /v1/agents/{id}
```

An agent is a persisted, versioned configuration. An update that changes it bumps the version while the ID stays in use, so the listing tool keeps pointing at the same agent. Running sessions keep their pinned version, and new sessions get the latest unless they pin one.

There is one exception. An agent managed with `ant apply` is changed by editing its file and re-running the command, because an update made outside the files makes the next `ant apply` refuse to run.